AfterShip Channels for TikTok Shop, a plugin for Claude, has five creator tools: `search-creators`, `resolve-creators`, `get-creator`, `get-creator-lists` and `get-creator-list`. For samples it offers `get-samples` and `get-sample`. Outreach has a similar plural and singular pair, `get-outreaches` and `get-outreach`. These nine tools appear in the plugin's Claude marketplace listing.